An office administrator wrote a script that clicks a fixed spot on the screen to press a button on a supplier's website. It worked on her desktop monitor and missed the button once she resized the window. The README of Anthropic's browser-use-demo quickstart describes this weakness of coordinate-based automation: pixel coordinates break when windows resize. The demo's alternative is element-based targeting through the `ref` parameter, and the README lists reliability as its advantage, because a reference works across different screen sizes and layouts. In the demo, JavaScript utilities generate the `ref` identifiers for page elements, and Claude's browser tool can then interact with an element by its reference. Coordinate parameters remain available in the tool as a second way to target elements. The utilities are in `browser_use_demo/browser_tool_utils/`.